**Reacting to a failed build inside a slash command**

A Claude Code slash command that runs a plugin's build script can signal failure by echoing a marker when the script fails:

```markdown
!`bash ${CLAUDE_PLUGIN_ROOT}/scripts/build.sh 2>&1 || echo "BUILD_FAILED"`
```

The variable in the path stands for the plugin's absolute location. The prompt then covers both outcomes. After a successful build, Claude reports success and the output location. After a failed one, it analyzes the error output, suggests likely causes and provides troubleshooting steps. This example is the error handling pattern of command-development, a skill in the plugin-dev plugin.